The `cold-start-interview` skill of Anthropic's commercial-legal plugin (claude-for-legal repository) closes with a note headed "Your practice profile learns." It tells users that the profile, the file holding their playbook and escalation rules, gets better with use. Output that feels off is usually a position to tune, and the output will say which one. Saying "update my playbook to prefer X" or "change my escalation threshold to Y" makes the relevant skill write the change. The note ends: "Ten minutes of setup gets you a working profile. A month of use gets you one that reads like you wrote it yourself."